After an agent run died from a fatal error, Kenji found his notebook cell still spinning and its helper watchers still holding connections. His workaround was restarting the kernel by hand.

His loops checked only for idle. Claude Managed Agents (beta header `managed-agents-2026-04-01`) also emits terminated status events, and every stream loop should break on them so that an unrecoverable session error ends the loop instead of leaving the stream open. The name depends on the stream: `session.status_terminated` on the session-level stream, and `session.thread_status_terminated` on a child thread's stream. Handle each one alongside its idle counterpart, `session.status_idle` or `session.thread_status_idle`. In Python, where `thread_id` is the `session_thread_id` from a `session.thread_created` event:

```python
BETAS = ["managed-agents-2026-04-01"]

with client.beta.sessions.events.stream(session.id, betas=BETAS) as stream:
    for ev in stream:
        if ev.type in ("session.status_idle", "session.status_terminated"):
            break

with client.beta.sessions.threads.events.stream(
    thread_id, session_id=session.id, betas=BETAS
) as thread_stream:
    for ev in thread_stream:
        if ev.type in ("session.thread_status_idle", "session.thread_status_terminated"):
            break
```